Production deployment within days of adopting the Claude Agent SDK is one of the results that Anthropic's case study credits to an enterprise operations startup. The SDK, a toolset that helps developers build agents on top of Claude Code, handles orchestration across that startup's workflows, and Anthropic's Zero Data Retention mode covers each API call. The company is Duvo, whose retail and CPG operations agents rely entirely on Claude.